**Threads connected to the owner's computer and project deletion**

A thread connected to the owner's computer stops the Claude Compliance API from deleting a project in the new projects experience, and the request ends in 409. The owner has three ways to lift the block: disconnect the computer from the thread in Claude, resolve the thread, or delete the thread. After that, send `DELETE /v1/compliance/apps/projects/{project_id}` again. Alternatively, the owner can in most cases delete the project in Claude, although this can also leave some sessions. If neither route works, contact your Anthropic representative and provide the `request-id` response header.